`calendar:write:quick_add_event`, `calendar:write:move_event`, `calendar:write:import_event` and `calendar:read:instance_event` are granular OAuth scopes for specialized Zoom Calendar event operations. According to the Zoom plugin's reference `granular-scopes.md` in Anthropic's knowledge-work-plugins repository, the first is for quick adding an event, the second for moving an event from one calendar to another, the third for importing an event, and the fourth for listing all instances of a recurring event. Every one is paired with a variant that carries the `:admin` suffix, such as `calendar:write:move_event:admin`.